**Getting real names for non-official plugins in Claude Code telemetry**

To learn exactly which community or third-party plugins members load and install, an organization exporting Claude Code's OpenTelemetry events has to change the default. Out of the box, the plugin loaded event hides those names behind the literal `third-party`, and the plugin installed event drops the name fields altogether. One setting reveals the names in both events:

```text
OTEL_LOG_TOOL_DETAILS=1
```

Community and third-party refer to marketplace tiers, the categories of catalog that sit beside the official tier.